Paging parameters `limit` and `page` can both be left off a request to the Claude Code Analytics API, the Admin API endpoint for daily Claude Code usage. `limit` takes an integer and sets how many records one page holds; the default is 20 and the maximum is 1000. `page` takes a string, namely the opaque cursor token found in the `next_page` field of the previous response. This request asks for the largest permitted page:

```bash
curl "https://api.anthropic.com/v1/organizations/usage_report/claude_code?\
starting_at=2025-09-08&\
limit=1000" \
  -H "anthropic-version: 2026-10-21" \
  -H "x-api-key: $ANTHROPIC_ADMIN_KEY"
```